**`inferenceCredentialKind: "external-idp"` in Claude Desktop**

`inferenceCredentialKind: "external-idp"` is a credential setting that Claude Desktop v2.7032.0 (2026-09-22) added for third-party (3P) deployments on the gateway and Bedrock providers. With it, users sign in through the organization's OpenID Connect identity provider (IdP). The shared keys `inferenceIdpOidc` and `inferenceIdpAuthFlow` configure that sign-in, which uses the system browser by default or, as an alternative, the OS Microsoft Entra broker. Every inference request then carries the user's token as its Bearer credential. On Bedrock, `inferenceBedrockBaseUrl` is required and models must be listed in `inferenceModels`.